**Q: Drawing up a data map for our agents. Should Managed Agents sessions go in the "covered by EFS" column?**

Put them in the other column. Enterprise Frontier Safeguards (EFS) on Claude Platform lets you bring your own storage and do your own review, but it doesn't cover Claude Managed Agents session data. Anthropic stores the data for each session, and that includes the session's prompts and responses.

This applies even in an EFS workspace that qualifies to run sessions with Anthropic Human Review off. Being allowed to run a session there doesn't bring its data under EFS, so list Anthropic as the party storing it.